**When a Claude Code mod's prompt caching silently does nothing**

Caching can fail while the model still answers normally. The Claude API skips a prefix shorter than the model's minimum and raises no error. An LLM gateway may remove the `cache_control` field and still report success. Claude Code itself sends the text without breakpoints in two cases: a `DISABLE_PROMPT_CACHING` variable covers the model, or a different mod has rewritten the beginning of the text. All four leave one signature on answered `$.model.complete` calls, which is a zero in both `usage.cache_creation_input_tokens` (tokens written) and `usage.cache_read_input_tokens` (tokens read).